A food bank's operations manager has spent three weeks of evenings on volunteer paperwork. He has half a handbook, two mismatched role sheets and a spreadsheet that agrees with neither. Each piece was written separately, and at this pace the full set is a long way off.

Claude suits this job, and Claude Academy recommends it for building a volunteer management system for a specific reason: Claude can process complex information and synthesize frameworks. That ability gives the resulting system depth and sophistication, and it changes the timescale. An organization develops a complete system in hours, where assembling documents piece by piece takes weeks. In practice, the manager stops drafting one file at a time. He describes the whole program to Claude in one request, lists the role descriptions, onboarding materials, message templates and tracking tools he needs, and lets Claude build them as a set.